**Client duty to mirror tool parameters into headers**

A developer writing a Model Context Protocol (MCP) client for the Streamable HTTP transport, revision 2026-07-28, cannot skip parameter mirroring. If a server's tool definition flags certain parameters, a conforming client has to copy their values into `Mcp-Param-{name}` HTTP headers when it calls the tool. Servers aren't obliged to flag anything, yet client support is a MUST. The flag in question is the `x-mcp-header` property in the tool's `inputSchema`. An exception applies to clients that use a different transport, stdio for example: they are permitted to disregard `x-mcp-header` completely.